"Everything else" is the final term in the approximate equation for the wall-clock time of a Claude API task: task time = calls × time to first token + output tokens ÷ output speed + everything else. It stands for what happens outside the model. That includes tool execution, the network, queues, a compaction, a retry after a rate limit, and the processing the application does itself.